`transcript_page_read_limit_exceeded` is an error code returned in `error.details.error_code` on a 400 from the Compliance API's local session messages endpoint. Local sessions are those that run on users' machines, as opposed to remote sessions, which run in the cloud. The code means that a page of a very large session's transcript is too large to read. It can appear even when every parameter is valid, and the same request should not be resent.